A high school teacher who pays nothing for Claude heard from a colleague that one account could now open other tools too. He suspected the convenience was reserved for paying subscribers.

His plan is included. Sign in with Claude, the feature that lets users sign up for or sign in to supported plugins with their Claude account, launched in beta on December 16, 2026. Anthropic made the beta available on five plans: Free, Pro, Max, Ultra and Team. Plugins connect Claude to apps and tools, so the teacher on Free can use his Claude account with any plugin that supports the option, just as his colleague on a Pro plan can. On every one of these plans, the sign-in is for account creation and login only.